A 50-word summary, four bulleted lists and a 30-word strategic response make up the profile that Anthropic's market-intelligence prompt wants from Claude for each rival company. After `<name>`, the summary goes in `<overview>`. The lists go in `<strengths>`, `<weaknesses>`, `<opportunities>` and `<threats>`, nested in `<swot>`, and the response goes in `<strategy>`. The element that wraps them all is `<competitor>`:

```text
<competitor><name>Rival Inc</name><overview>A 50-word summary.</overview><swot><strengths>- Bullet points</strengths><weaknesses>- Bullet points</weaknesses><opportunities>- Bullet points</opportunities><threats>- Bullet points</threats></swot><strategy>A 30-word strategic response.</strategy></competitor>
```